**Exit codes 1 and 2 from the scheduled reviewer**

When the Claude Cookbook's `scheduled_review.py` (Python Claude Agent SDK) is called incorrectly, it exits 2 and reports `stage=usage`. When a review starts but hits a terminal error, usually by exceeding a turn or budget bound, it exits 1 with details like `stage=cold subtype=error_max_turns reason=max_turns`. An exceeded bound leaves the session file in place and is solved by changing the configuration. Do not read `cost_usd=0.0000` after a session crash as a free run, because the cost is simply unknown. Both cases call for an alert and share one marker at the start of the line, `REVIEW-RUN-INCOMPLETE`.